**Model choice and API parameters as cost and latency levers**

Model choice and API parameters, specifically `effort`, `max_tokens` and caching, are usually the biggest levers when a Claude app is hill-climbed for lower cost or lower latency. Hill-climbing here means changing the app and re-running a fixed eval round after round. Because these settings carry so much of the possible gain, the `/claude-api hillclimb` workflow has the user state explicitly whether they are in scope or out of scope before the loop begins.